**Q: `/deploy-checklist` rollout steps: what order, and how long do I watch metrics?**

Watch them for 15 minutes. The Deploy list in the template of the deploy-checklist skill, part of the Engineering plugin in Anthropic's knowledge-work-plugins repository, has five steps in this order:

```markdown
### Deploy
- [ ] Deploy to staging and verify
- [ ] Run smoke tests
- [ ] Deploy to production (canary if available)
- [ ] Monitor error rates and latency for 15 min
- [ ] Verify key user flows
```

Staging and smoke tests come before anything reaches production. The production step asks for a canary only if one is available. Once the release is live, the 15-minute watch covers both error rates and latency, and the list ends with verifying key user flows.